# Briefing: Four Design Principles in Anthropic's mcp-builder Skill

**Subject.** Anthropic's mcp-builder skill, published in the `anthropics/skills` GitHub repository, guides Claude in building servers for MCP (Model Context Protocol). Such a server gives LLMs tools for working with an external service. The skill judges a server by how well it enables LLMs to accomplish real-world tasks, and it sets out four principles under the heading "Understand Modern MCP Design."

**Coverage and workflows.** A server can expose an API's endpoints comprehensively, or it can offer specialized workflow tools. The skill asks for a balance between them. Workflow tools can be more convenient for specific tasks, while broad coverage leaves agents free to compose operations. Results depend on the client: some clients benefit from code execution that combines basic tools, and others work better with higher-level workflows. In cases of doubt, comprehensive API coverage takes priority.

**Names.** Agents find the right tool quickly when names are clear and descriptive. The skill calls for action-oriented naming and consistent prefixes, and its examples are `github_create_issue` and `github_list_repos`.

**Context.** Tool descriptions should be concise, and tools should return focused, relevant data. Agents benefit from being able to filter and paginate results. The skill notes that some clients support code execution, which can help agents filter and process data efficiently.

**Errors.** An error message should be actionable. In the skill's words, it "should guide agents toward solutions with specific suggestions and next steps."